Halfway through an afternoon of testing, a Ruby script at a crossword puzzle publisher starts getting 401 errors on calls that had succeeded earlier. Its developer is connecting the company's Amazon S3 bucket to Claude and hasn't changed any code.

The credential is the place to look. Admin API requests for customer-owned storage in Enterprise Frontier Safeguards (EFS, in beta) all use an access token with the `org:admin` scope, and the account behind the token must hold the admin role. The Anthropic Ruby SDK, like the other Anthropic SDKs, takes it from `ANTHROPIC_AUTH_TOKEN`. That token doesn't last long, and a 401 response means it is time to obtain a new one. The developer gets a fresh token, sets the variable again and reruns the script. She also confirms that `ANTHROPIC_API_KEY` is unset, because the SDK sends the key when both variables are set.